Devon, a data platform engineer, has a draft plan from Claude for reworking an import job. It looks reasonable, but he can't tell whether it is finished or whether he is only tired of reading it.

Claude Academy's AI-native SDLC playbook advises interrogating a plan produced in Claude Code plan mode, where Claude cannot edit files until the plan is accepted. Devon asks Claude three questions: what the change could break, which step is most risky, and what other options Claude chose not to do. He then iterates against a clear test, which is whether an engineer who has never seen the conversation could implement the change from the plan alone. When the plan passes, he commits it as `plan.md`, accepts it and lets Claude implement. With a solid plan, the implementation is often a single pass.